**Preserved thinking check**

The API's preserved thinking check is the origin of the `bound to a different conversation` rejection that Claude Code can receive. The check fails when `system`, `tools`, or earlier `messages` content differs from the request that produced the thinking. An LLM gateway sitting between Claude Code and the upstream provider can therefore cause the rejection itself if it rewrites any of that content. Claude Code responds by removing earlier thinking blocks and retrying.